A developer inherits an admin dashboard that prints a label beside each throughput cap and each permission role. The labels come from `group_type` and `name`, and he wants to know which fields to rely on before he extends the page.

Both fields were deprecated in the Anthropic C# SDK, meaning they were marked as no longer the preferred choice, and new fields arrived in the same releases. On rate limits, version 12.49.0 (2026-09-18) deprecated `group_type` and added `group` with `display_name`. On RBAC (role-based access control) roles, version 12.54.0 (2026-10-07) deprecated `name` and added `display_name`. His dashboard should read `display_name` from a rate limit's `group`, and `display_name` from each role. Version 12.54.0 is the first release that has both new fields.